**Asking for too many rows per page**

To shorten a backfill, a developer on an analytics pipeline sets one global page size of 5000 for every list call to Claude Platform's Compliance API. One call fails with HTTP 400 `invalid_request_error`:

```text
limit: Input should be less than or equal to 1000
```

The `limit` value is above what that endpoint allows. The number in the message, 1000 here, is the maximum for the endpoint that returned the error. It is not a platform-wide figure, because every Compliance API list endpoint has its own `limit` range.

Swapping the global constant for 1000 may therefore not suit the other lists. The developer stores a page size per endpoint, taking each range from the parameter constraints on that endpoint's Compliance API reference page, and resends the failed request with a `limit` inside the range.